Shared blind spots, an uncaught compromised or mistaken reviewer, and attention spread thin over many focus areas are what splitting code review among several agents avoids, in the view of Anthropic Deputy CISO Jason Clinton. He considers such a split much more effective than a single mega-prompt or super security agent. Anthropic works this way: opening a pull request automatically triggers several review agents, each with one narrow focus, and each drawing on retrieval-augmented generation (RAG) for added context and memory about past incidents.